Four runtime checks stay acceptable in the Anthropic SDK for Python: a null check on an optional value, a check on a value deciding a security or permission question, a tool runner parsing a model's tool input into the tool's declared type, and guarding an otherwise throwing read into a possibly non-object error body (its fields still pass through as-is). Other new checks of API responses, tool input included, or of input the caller's types cover are Important findings if the code could proceed without them. Idiom, robustness or a clearer error for an already failing value does not excuse them, says REVIEW.md in anthropics/anthropic-sdk-python.